**Scheduled deployments on a self-hosted server**

Scheduled deployments come with extra limits on a self-hosted Claude Managed Agents server. The limits concern what a scheduled deployment can use. Timing deserves a check as well, because runs can be late or skipped. Review both points when moving an application with scheduled deployments from the hosted service to your own server.